Cache writes on Claude Mythos 5 come in two durations with different prices: $12.50 per million tokens (MTok) for the 5-minute write and $20 per MTok for the 1-hour write. A cache read costs $1 per MTok, which is 10% of the model's $10 base input price. That 10% share is not universal, since other Claude models price prompt cache reads at different percentages.